**Q: What do I have to pass to `anthropic_beta_tunnels`? Any required inputs?**

Nothing is required. In the Anthropic Terraform provider (`anthropics/anthropic`, in public beta), the `anthropic_beta_tunnels` data source accepts three arguments, and all three are optional:

- `betas` (List of String): extra values to send in the `anthropic-beta` header.
- `include_archived` (Boolean): whether archived tunnels are included in the results.
- `max_items` (Number): the maximum number of items to fetch.

An empty block is therefore a valid way to list tunnels, and you add arguments only to change the defaults:

```hcl
data "anthropic_beta_tunnels" "example" {
  include_archived = true
  max_items        = 10
}
```